**Q: In the "Ship Your First Managed Agent" workshop, my coding agent finished Part 1 and just stopped, leaving functions that throw errors. I'm guessing that's deliberate?**

It is. The workshop's `AGENTS.md`, in Anthropic's anthropics/cwc-workshops repository, instructs the coding agent: "One part per request, then stop." It must not begin the next part even when that part looks easy. The later stubs in `agent.py` keep raising `NotImplementedError` because the dashboard uses them to show which parts are on.

Order matters too. If you ask for a part while an earlier one is still a stub, the coding agent is told to do the earlier one first and say so. There is a single exception to the one-part rule: an explicit request for all of it, such as "build everything".